**Q:** How do I know that what we configure in the Claude for Government portal actually ends up applying in people's Claude Code sessions?

**A:** Test it with a real change. On the **Config** page, where an organization's Claude Code settings are set, pick a test organization and change one visible setting under **Claude Code**. Start a new Claude Code session as a member of that organization, and confirm that the change took effect. Only a gateway sign-in delivers the organization's settings to the Claude Code command-line tool, so the test member needs to be signed in through the **Cloud gateway** screen. This is the last of the confirmation checks to run on one device before a wider rollout. Claude Code is in early access in Claude for Government.